**Using a byte order mark in a Claude Code PowerShell command**

A command that needs a byte order mark or a Mongolian vowel separator can't carry it as a literal invisible character in Claude Code. It can produce the character inside a double-quoted string with `$([char]0xFEFF)` for the byte order mark or `$([char]0x180E)` for the separator. It can also read the text from a file, or drop the character if it isn't needed. A literal U+FEFF or U+180E makes the PowerShell tool refuse the command with an error that begins `Error: command contains the invisible character U+FEFF`.